A hobbyist genealogy site limits what each family-tree search may cost. Its developer got one alert when a search ran out of money, raised the limit, and now wonders whether a second alert will come or whether he must start checking by hand.

In Claude Managed Agents, that limit is the session's budget, whose amount is given in cents ("500" is $5). The webhook `session.budget_reached` fires when the session reaches its budget and pauses. It fires at most once for each budget value that is set, so an unchanged budget yields no reminders. Changing the budget arms the event again, which means his raised limit can trigger a fresh alert. His endpoint must be subscribed to `session.budget_reached` to receive it. Webhooks are in beta on the Claude API and Claude Platform on AWS.